The built-in tool schema check of the Anthropic Java SDK runs inside `addTool()` on the beta `MessageCreateParams` builder and inspects the JSON schema derived from a tool class. Its rules are close to the subset of JSON Schema that the Claude API supports, but they are not identical: the SDK check rejects `pattern` and `default`, for example. A second argument hands the check for that one tool over to the API. Here `GetWeather` is the application's tool class:

```java
.addTool(GetWeather.class, JsonSchemaLocalValidation.NO)
```